**Does Japanese consumption tax change the currency of an Anthropic bill?**

*I heard that once Anthropic charges Japanese consumption tax, all billing for customers in Japan switches over to yen. Should I update our payment setup for that?*

No, the tax does not cause a currency switch. Your Anthropic billing currency remains unchanged with the 10% Japanese consumption tax (JCT), which applies to invoices from April 1, 2026 onwards. Yen does appear in one place, which may be where the confusion started: the JCT amount is shown in Japanese Yen (JPY) on your Tax Qualified Invoice (TQI). That JPY figure states the tax amount, while you continue to be billed in the same currency as before.